Adding a model entry removes the need for the provider's model list. On a self-hosted Claude Managed Agents server with `inference.provider` set to `anthropic` or `bedrock`, the entry lets agents use a newer model that the server couldn't find because it can't read the list, the situation that makes saving an agent fail with `model is not supported`. Give the entry an `effort_default`, or the model can inherit an earlier model's default effort level. Restart your servers after changing the settings.